**Granting the same permission again and again**

Hannah, a QA engineer, has Claude Code tear down her disposable test environment with `terraform destroy` several times a day. She approved it in chat at nine, and at eleven the same command was blocked again.

This follows from how auto mode handles approvals. Auto mode is the Claude Code permission mode in which a classifier model reviews actions instead of the user, and `terraform destroy` is blocked by default. An approval stated in conversation covers one destructive action. If Claude tries the same action later, the classifier can block it again, unless the approval was granted as standing.

Hannah can word her approval as standing instead of approving a single run. Because the teardown is a routine pattern, she can also add it to `autoMode.allow` and stop approving it one action at a time. The classifier's precedence order still keeps some blocks out of an approval's reach.